**`ant` install commands**

`ant` is the CLI used to run a Claude Managed Agents (beta) self-hosted worker. Use one of these methods, then check the result with `ant --version`:

```bash
# macOS, Linux, WSL
curl -fsSL https://platform.claude.com/install/ant.sh | sh

# macOS with Homebrew
brew install anthropics/tap/ant

# From source, Go 1.26.11 or later
go install github.com/anthropics/anthropic-cli/v2/cmd/ant@latest
export PATH="$PATH:$(go env GOPATH)/bin"
```

The `export` line is needed only if that directory isn't on your `PATH` yet. On Windows, install with the curl command inside Windows Subsystem for Linux (WSL); if you sign in there, run your code in WSL as well so it finds the sign-in.